Mei, a data engineer at a university lab, has three AWS values exported in her terminal: an access key ID, a secret access key and a session token. She has found a place for the first two in her curl command for renaming an agent's session, but the third has nowhere obvious to go.

In the Managed Agents Update Session example (beta) for Claude Platform on AWS, the session token travels in its own header, `x-amz-security-token`. The key ID and secret go to `--user` for SigV4, the AWS request signing that authenticates the call, and the token sits alongside them:

```bash
--aws-sigv4 "aws:amz:$AWS_REGION:aws-external-anthropic" \
--user "$AWS_ACCESS_KEY_ID:$AWS_SECRET_ACCESS_KEY" \
-H "x-amz-security-token: $AWS_SESSION_TOKEN"
```

`$AWS_SESSION_TOKEN` is an AWS credential. It is unrelated to `$SESSION_ID`, which identifies the Managed Agents session in the URL `https://aws-external-anthropic.$AWS_REGION.api.aws/v1/sessions/$SESSION_ID`.